# Worked example: resolving plugin installation settings for four members

In the Claude Enterprise Plugins API, installation settings decide who can use an organization-owned plugin. The value appears in `installation_preference` fields, in `organization_installation_preference` on the plugin, and in `default_installation_preference` on the marketplace (the plugin's container). The four values, from most to least permissive, are `required` (installed, not removable), `auto_install` (installed, removable), `available` (installable on request) and `not_available` (hidden).

Suppose a plugin has this configuration:

- Marketplace default: `available`
- The plugin's own organization-wide setting: `required`
- Pilot group: `available`
- Support group: `auto_install`

First find the organization-wide value. The plugin's own setting comes before the marketplace default, and `not_available` applies only if neither exists. Here the result is `required`. Then resolve each member:

| Member | Groups holding a setting | Result | Reason |
| --- | --- | --- | --- |
| Ana | None | `required` | The organization-wide value applies |
| Ben | Pilot | `available` | The group value replaces the organization-wide one |
| Chi | Support | `auto_install` | The group value replaces it here too |
| Dev | Pilot, Support | `auto_install` | The most permissive group value wins |

Ben's row shows that the organization-wide `required` does not compete with group values. To bring Pilot members onto an organization-wide rollout, set the organization-wide value and afterwards remove Pilot's setting. Ben then gets `required`.

Two further changes alter the results. Deleting the Support group, one of the role-based access control groups, strips its settings from every plugin, so Chi gets the organization-wide value. Removing the plugin's organization-wide setting restores the marketplace default: Ana gets `available`, and the plugin reports `organization_installation_preference_inherited: true`.